`company-profile.md` is a company profile shared by the plugins in Anthropic's anthropics/claude-for-legal repository. It lives at:

```
~/.claude/plugins/config/claude-for-legal/company-profile.md
```

When the file exists, the legal-builder-hub cold-start interview has Claude read it and show the user a one-line confirmation of its details. The user can say "update" to change the shared profile. Once the user confirms, Claude skips the company questions and moves straight to the ones specific to the plugin.